The operator of a greenhouse-monitoring service sees new agent sessions refused with `is not available for this session`. Dozens of older sessions were created with the same tool setting, and she begins drafting a script to tear them all down and rebuild them without it.

That script isn't needed on account of this error. In Claude Managed Agents (beta, header `managed-agents-2026-04-01`), when Anthropic stops offering async tools for new sessions, sessions that already exist keep their async tools.

The error she sees has status 400 and the code `async_tools_unsupported`, and a withdrawn offer is one of its possible causes. It arises while creating a session, so the change belongs in the creation code: omit `async_tools` for new sessions, or contact support. The greenhouse sessions created earlier can be left as they are.